A dental practice owner, Tomasz, is considering an AI tool for his payables, and one worry holds him back. He fears that a tool asked which suppliers to pay might go ahead and pay them, or might send an answer to his bank that he has never read.

The Claude marketplace listing for Orla Finance Ai Recipes addresses this directly. It states: "No skill moves money or sends anything without your yes." The plugin is a set of finance recipes packaged as skills, and the statement covers all of them, including orla-recipe-bills-due, which says which supplier bills to pay now, and orla-recipe-bank-request-reply, which answers a bank's request for information. According to the listing, a payment or an outgoing message needs the user's approval first, so Tomasz has to say yes before either happens.